**Q: We only filled in one side of our playbook for the commercial-legal plugin. Can vendor-agreement-review still handle a contract where we're on the other side?**

Not until that side is configured. The skill (anthropics/claude-for-legal) has Claude read the part of the config that matches your company's role, either `### Sales-side playbook` or `### Purchasing-side playbook`, and state in the output which side was applied so the reviewer knows. If the matching side reads `[Not configured]`, Claude is to stop and tell you to run this before the review can proceed:

```
/commercial-legal:cold-start-interview --side <side>
```

Here `<side>` stands for the side that is missing.